The tunnel domain is the hostname that each Claude Enterprise MCP tunnel has, for example `abc123.tunnel.anthropic.com`. The tunnel stack holds a route to each Model Context Protocol (MCP) server. You name every route, and that name becomes a subdomain of the tunnel domain, while the route points to the server's internal HTTP or HTTPS URL. A route named `docs` to a server with the path `/mcp` gives this connector URL:

```
https://docs.abc123.tunnel.anthropic.com/mcp
```